A negative money figure in an Excel data pack should read $(123.0) and not -$123. Amounts stated in millions use the format `$#,##0.0`, while amounts in thousands use `$#,##0`. These conventions apply to rows that measure money, such as revenue, sales, income, EBITDA, profit, cost, cash, debt, assets, liabilities, equity and capex, all of which carry the $ sign. They make up Rule 1 among the essential rules that the datapack-builder skill gives Claude in Anthropic's Investment Banking plugin.